**Q: Will my older MCP client break when servers start sending `icons` and `websiteUrl`?**

No. The Model Context Protocol proposal SEP-973 (created 2025-07-15) made both fields optional on purpose, so existing implementations remain fully compatible. A client that ignores `icons` and `websiteUrl` falls back to its existing behavior, which means it goes without the added images and website link and otherwise works as before. The same optionality helps implementations that provide the metadata: one written before the proposal does not have to add either field to stay compatible. You can adopt icon rendering or documentation links when your interface is ready for them, following the current MCP specification for authoritative requirements.